**The MSCI Connector's tool list**

The MSCI Connector for Claude lists 24 tools on its Claude marketplace page. The first is `calculate_metrics`. The other 23 can be grouped by a short element in their names: nine contain `index`, one contains `pa`, three contain `pci`, three contain `tpm`, four contain `rai` and three contain `at`. For instance, `fetch_index_data` belongs to the `index` group and `get_rai_catalog` to the `rai` group.